Five artifact names, all beginning with `anthropic-java-`, cover cloud platforms in the Anthropic Java SDK:

- `anthropic-java-vertex`
- `anthropic-java-bedrock`
- `anthropic-java-foundry`
- `anthropic-java-aws`, which is for Claude Platform on AWS
- `anthropic-java-google-cloud`, which is in beta and is for Claude Models on Google Cloud (Anthropic managed)

Whichever one matches the platform is added next to `anthropic-java`, at the same version as that base artifact.